**An API key landed in the setup token's place**

Someone pastes an API key at the setup token prompt for a Claude Enterprise MCP tunnel. The key keeps working, and revoking it would also cut off everything else that relies on it, so those uses get checked before the revocation. A setup token from a different tunnel is found on that other tunnel's page. One credential is handled by replacement, not revocation: a connect token in use by an install. If the tunnel is a research preview one, this applies starting with release 3.0.0.